The `/claude-api hillclimb` final report names the levers still untried on a Claude-powered app without waiting to be asked. Entries are concrete: `effort=medium` looked promising on latency but the prompt wasn't re-tuned for it, a tool description is still vague, or the judge (the model grading the eval) could move to `claude-sonnet-5-6`. Ideas that needed a bigger change than the target allowed are listed too. The report is equally specific about why each applied change helps; "reworded the system prompt" is not enough.